**Akil — New York City: Public Records in Claude**

Akil — New York City is a listing in the Claude plugin marketplace that brings New York City public records into Claude. Five broad subjects are open to its users: properties and permits, public schools, city contracts and spending, organizations, and neighborhood context. The records are offered together with source references, context, and coverage limits.

The listing says that Akil helps connect records with four kinds of keys: addresses, tax-lot IDs, districts, and source-specific identifiers, meaning identifiers that belong to one particular source of records.

Akil exposes its functions to Claude as named tools, and the names begin with the prefix `akil_`. Property research shows the pattern clearly. Among the tools concerned with buildings and land are `akil_building_permits`, `akil_building_violations`, `akil_building_violation_record`, `akil_acris_transactions`, and `akil_brownfield_sites`. Two of these have similar names and are easy to confuse: `akil_building_violations` is plural, while `akil_building_violation_record` uses the singular and ends in "record."

Three boundaries define what Akil is. Its access to public records is read-only, so it is a means of looking records up and not of changing them. Its coverage is focused on New York City. And Akil does not make official agency determinations, which means that material retrieved through it in Claude should not be treated as an agency's ruling.